Tools from a Model Context Protocol (MCP) server can keep working in Claude Code while you are signed out of that server. This happens after the server returns `401 Unauthorized` for your token, Claude Code makes a single connection attempt without it, and the server responds. The refused token is then deleted. A second rejection instead leaves the server marked in `/mcp` as needing authentication. Claude Code takes this tokenless route when the stored OAuth login has no refresh token.